**Q: In a skill made by ppt-template-creator, how does the code set a slide's title?**

The ppt-template-creator skill, part of the financial-analysis plugin in Anthropic's anthropics/financial-services GitHub repository, turns a user's PowerPoint template into a reusable skill. The SKILL.md template it gives for that generated skill fills titles with python-pptx. The code loops over `slide.shapes`, checks `hasattr(shape, 'placeholder_format')`, and sets `shape.text` on the shape whose `placeholder_format.type` equals 1, the TITLE type:

```python
for shape in slide.shapes:
    if hasattr(shape, 'placeholder_format'):
        if shape.placeholder_format.type == 1:  # TITLE
            shape.text = "Slide Title"
```

In this pattern the title is found by its placeholder type rather than by an index number.